Managed Agents is Anthropic's alternative to hosting the Claude Agent SDK yourself. The agent loop runs on Anthropic's side, and your application's job is to send events and receive streamed results. It can do so through the client SDKs or through the REST API. Consider Managed Agents when you have no need to run the agent loop on your own infrastructure.